**Why a rejected `initialize` on stdio has no fixed error code**

An `initialize` request sent over stdio to a Model Context Protocol (MCP) server that supports only revision `2026-07-28` or later has two faults at once. The server does not know the method, and the `_meta` fields it requires on each request are absent. It answers with a JSON-RPC error whose code is left to the implementation. The sender, built for `2025-11-25` or earlier, has no fall-forward mechanism for moving up to the newer protocol. MCP lists this failing case as a legacy client with a modern server.